**My lead said to "do the free wins first" on our Claude integration. What counts as one?**

*First month on the job, and I nodded without knowing what she meant.*

A free win is a Claude API cost lever that reduces spend without lowering output quality. There are five:

- prompt caching, which stays on permanently
- input-token hygiene, including a prompt audit of prompts, skills and tool descriptions
- loop hygiene
- output-token hygiene
- batch processing

These come before any tradeoff lever (budgets, effort, model choice, multi-model architectures), because tradeoffs change what the model can do and these five don't. "Free" refers to quality only. Batch processing adds latency, so measure seconds as well as dollars if response time matters to your users.